A print shop's agent drives a desktop layout program to queue jobs. The developer wrote the environment that carries out the agent's actions herself, and it has no way to magnify part of the screen. She is moving this computer use integration from Claude Haiku 4.5 to Claude Haiku 5.5 and needs the steps.

1. Drop the `computer-use-2025-01-24` beta header.
2. Replace the `computer_20250124` entry in `tools`, which returns a 400 error on Claude Haiku 5.5, with `{"type": "computer_toolset_20260801"}`.
3. Make the other request and agent-loop changes that a migration from `computer_20251124` to the toolset requires.

Her missing magnifier calls for one more edit. Zoom is on by default in the toolset, so when an environment doesn't implement zoom, the developer adds:

```json
"configs": { "zoom": { "enabled": false } }
```